Tomasz maintains a research assistant for an investment newsletter. By the time it starts writing, its conversation is stuffed with raw search output and lookups that led nowhere, and he has been trimming that material by hand.

Sub-agents in the Claude Agent SDK for Python address this as a matter of context engineering, meaning control over what enters an agent's context window. A sub-agent is a worker defined with `AgentDefinition`, which the main agent invokes through the `Task` tool. It has its own isolated context window, and its tool calls, back-and-forth and dead ends all stay there.

If Tomasz moves the searching into a `researcher` sub-agent, the main agent's context stays clean. A researcher might make twelve tool calls and hit three dead ends, but the main agent receives only one message with what the researcher found.